**`GOOGLE_CLOUD_PROJECT` is exported and I passed a base URL, yet the `ant` CLI isn't using Claude Models on Google Cloud (Anthropic managed). Why?**

Neither of those switches the CLI over, alone or together. The `ant` CLI uses this offering only when the project, workspace ID or location setting is set, and `GOOGLE_CLOUD_PROJECT` doesn't count for that purpose. The four settings are available as flags:

- `--google-cloud-project`
- `--google-cloud-workspace-id`
- `--google-cloud-location`
- `--google-cloud-base-url`

Use one of the first three flags, or export the Anthropic-specific variables that the CLI picks up:

```bash
export ANTHROPIC_GOOGLE_CLOUD_PROJECT="my-project-id"
export ANTHROPIC_GOOGLE_CLOUD_WORKSPACE_ID="wrkspc_01AbCdEf23GhIj"
```

Update the CLI to the latest version too, since a version without support for this offering ignores the `ANTHROPIC_GOOGLE_CLOUD_*` variables.